Two sisters on Pro plans compare their Claude usage summaries. One sees check marks and suggestions, while the other sees cards with headings like "Delegation."

The second sister's monthly recap was saved in the older layout, which shows cards under four AI fluency skills until the recap is regenerated with the refresh icon. There are up to four cards on the web and Claude Desktop and up to three on iOS and Android. Each pairs an observation from her conversations with a next step, such as creating a skill or a project. The skills are:

- Delegation: what to hand off and what to keep
- Description: the context you give Claude
- Discernment: weighing what comes back
- Diligence: how you represent AI use in your work

Recaps need memory on and a Free, Pro, Max, or Ultra plan, not Team or Enterprise.